Nadia, a platform engineer, runs every agent session on her own host under one fixed rules file, and she wants the rules decided session by session instead.

The `openshell-policy/` demo in Anthropic's `anthropics/claude-quickstarts` repository, under `managed-agents/self-hosted-sandboxes/`, does this. It extends the `openshell/` demo, which runs each Managed Agents session in an NVIDIA OpenShell sandbox confined by `policy.yaml`. Its `start.sh` reuses `openshell/on-work.sh` and runs it with a hook set:

```
ON_WORK_HOOK=openshell-policy/dispatcher/hook.sh
```

That hook decides each session's policy. Because `openshell-policy/` is built on the other demo's script, Nadia has to get `openshell/` working first, and all of the OpenShell, Docker and gateway checks for `openshell/` still apply. The remaining setup commands are run from the `openshell-policy/` directory.